# Decision guide: which teams and which work should pilot Claude?

Two choices shape a Claude pilot at a financial firm: who takes part and what they work on. Anthropic's guide "Claude for the financial industry" gives advice on both in its Claude adoption roadmap.

**How many teams?** Choose two or three champion teams (the teams that use the pilot) rather than one. One team yields one data point. Two or three reveal whether, for example, time savings and quality gains are repeatable or came from a single team's motivation and skill.

**Which teams?** Favor those with a motivated lead who is already experimenting with AI, since they are likely to find the real use cases faster. Let the teams surface the use cases that matter to their function instead of prescribing them from above.

**Which work?** Ask whether the job is document-heavy and has a standard shape.
- If it does and sits in the front office, it might be the first draft of a research note, a pitch book section or a credit memo.
- If it does and sits in the back office, it could be a KYC file review, a regulatory filing or a claims summary.
- If the work is novel or high-stakes, avoid piloting Claude on it.

This advice matches the pattern Anthropic describes in what financial services teams tend to bring to Claude first: output-heavy work (spreadsheets, presentations, documents) that follows a standard shape and is reviewed by a senior person before it ships.

**How will you judge it?** Define criteria upfront. The roadmap names the team's cycle time on the pilot job before and after Claude, and how often a user keeps Claude's draft without a meaningful rewrite.